Claude for Teachers restricts what Anthropic does with student data to one purpose: providing the service. Anthropic doesn't sell or share that data. It doesn't use it for advertising or marketing or to build a profile of a student, and it doesn't collect it directly from students. If a student or parent makes a request about their information, Anthropic forwards it to the teacher or the district to handle and helps them respond.